Repeating setup in Anthropic's commercial-legal plugin replaces the existing profile at `~/.claude/plugins/config/claude-for-legal/commercial-legal/CLAUDE.md`, so the user gets a chance to see what changes. A user with a filled-in profile who omits `--redo` is to be asked whether a new interview is wanted and told that it overwrites the file. With `--redo`, the interview is repeated and a diff is displayed ahead of the overwrite. These instructions to Claude come from the cold-start-interview skill in anthropics/claude-for-legal.